# Decision guide: Meeting SDK Component View or Video SDK for a custom Zoom web UI

The Zoom plugin is a partner-built Claude plugin kept in Anthropic's GitHub repository anthropics/knowledge-work-plugins, and it helps plan, build and debug Zoom integrations. Among its use-case guides is "Custom Meeting UI (Web)", which deals with building a custom video user interface around a real Zoom meeting inside a web application. The guide settles which Zoom SDK such a project belongs to.

**Choose Meeting SDK Component View when:**
- the app has to join a real Zoom meeting;
- the meeting should render within your own page layout;
- you need custom placement and styling around the Zoom meeting UI;
- you still want Zoom meeting semantics, such as real join and start behavior.

**Rule out the Video SDK when:**
- what is required is specifically a Zoom meeting;
- the user expects Meeting SDK auth, meeting numbers, passwords, ZAK/OBF rules or webinar behavior.

**The exception:** the guide permits routing to the Video SDK only when the user is building a non-meeting custom session product.

Once Component View is chosen, the plugin's path through its skills is fixed. The primary skill is the Meeting SDK web Component View skill, at `meeting-sdk/web/component-view/SKILL.md`. Authentication questions go to the OAuth skill, `oauth/SKILL.md`, which the guide names as supporting auth guidance.